Oliver teaches high school chemistry and has spent an evening on a lab safety poster. He's tempted to try a bolder layout, but first he looks for a timeline of earlier drafts to fall back on, and he can't locate one.

He isn't overlooking a menu. Claude Design, the feature for making visual work by chatting with Claude, doesn't have version history yet.

Oliver can still protect the poster before he experiments. He tells Claude, "Save what we have and try a completely different approach." Claude saves the current project and confirms where it's saved, so he can refer to the earlier iteration later in the conversation. For small slips on the canvas, Cmd+Z (Ctrl+Z on Windows) undoes an action. The "Export" button in the upper right corner also offers formats such as PDF or a .zip download.